`x-amzn-requestid` is the AWS request ID that Claude Platform on AWS returns with its responses. It is the primary of two IDs and is indexed in CloudTrail, so it is the one for CloudTrail lookups. The secondary ID, `request-id`, is the Anthropic request ID and belongs in Anthropic support tickets. To read `x-amzn-requestid` with an Anthropic SDK, use the raw-response accessor, which exposes response headers; in Python that accessor is `with_raw_response`.